**Troubleshooting: HIPAA won't enable in Claude organization settings**

The HIPAA-ready version of Claude lets an organization process protected health information (PHI) under a Business Associate Agreement (BAA), with functionality and safeguards designed to support its HIPAA compliance requirements. It is switched on under Organization settings > Data and privacy > HIPAA Compliance. These are the usual reasons that the process stalls.

**The plan is wrong.** HIPAA is limited to Enterprise plans, both self-serve and sales-assisted. It can't be enabled on a Team plan or on Free, Pro, Max, or Ultra.

**You can't complete the flow as an Owner or Admin.** Accepting the BAA and enabling HIPAA is reserved for the Primary Owner. Ask that person to sign in and finish enablement.

**"Enable" is grayed out for the Primary Owner.** Some Enterprise organizations can't enable HIPAA from organization settings. Hover over the button to read the next step. If it says to contact Anthropic Support, reach out and request HIPAA.

**No HIPAA option appears under Data and privacy.** School and district organizations on Claude for Teachers don't have HIPAA configuration. They handle student data under the K-12 Terms of Service and the K-12 Data Processing Agreement, with FERPA-configured protections.

**You aren't sure that it worked.** Look for a checkmark in the HIPAA Compliance section. It confirms that the organization is configured to process PHI through Claude in accordance with HIPAA. Until it appears, HIPAA isn't enabled, even if you have sent a request to Support.

**The checkmark is there, but a team asks about Claude Code or Cowork.** Enabling HIPAA alone doesn't put these products under the BAA. The Primary Owner must also apply the HIPAA configuration to Claude Code (local mode) and Cowork (local mode).